`inferenceFoundryApiKey` is a string key in Claude Desktop on 3P, available since version 1.2581.0 and shown as **Azure AI Foundry API key**. It holds the API key that the app uses for Microsoft Foundry inference. The key is a long-lived secret distributed in the managed profile and shared among users, so it gives no per-user identity. It is the simplest way to start, suited to a proof of concept or a single team.